`mcp_servers` fits one situation: a Model Context Protocol (MCP) server that is remote, accessible by URL, and needed only for its tools. The parameter belongs to the MCP connector, a beta feature of the Claude Messages API, and each request pairs it with a matching `mcp_toolset` entry in `tools`. A local server, such as a local stdio server, is outside that situation. For it, use the Anthropic SDK's client-side MCP helpers, which convert between MCP types and Claude API types while your own code manages the MCP client connection.